**Configuration review: automatic pause in a first-day setup**

A developer submitted this proposed setup for risk detection, the daily Claude review of agent sessions on a self-hosted Claude Managed Agents server:

- Agents reviewed: the two that exist today, selected by hand
- Automatic pause: on from the first day
- Email: not configured
- First results: wait for tomorrow's check

**Agents reviewed.** Change this to all agents. With risk detection turned on for all agents, any agent created later is reviewed automatically, and nobody has to remember to add the third or fourth one.

**Automatic pause.** Hold this back for now. With the setting on, three or more high-risk sessions found by a check in 24 hours cause the server to pause the agent, and the pause lasts until an administrator resumes it. Pausing also ends whatever sessions the agent is running. Read real findings first, learn what gets flagged for these particular agents, and then decide. In the meantime, a flagged agent can still be paused by hand.

**Email.** Connect a mail server. It is done once, and it is what lets risk detection notify the team when a daily check turns up new high-risk sessions or pauses an agent. Combining automatic pause with no email, as proposed, means an agent could be stopped without an alert reaching anyone's inbox.

**First results.** Waiting is unnecessary. Checks do run daily, but clicking **Run check** in the console on the server starts one immediately, which gives the team findings to read sooner.